After an interview with Claude, Amira, an epidemiology analyst, sees a tidy chat message saying her research files are filled in. She is tempted to move on, and she is not sure where the files were saved anyway.

AI Fluency for Scientists (beta) on Claude Academy says to open the files and read them yourself instead of relying on the summary Claude shows in the chat. Amira leaves the chat and goes to the folder. On a computer, she opens Finder (Mac) or File Explorer (Windows), goes to the folder and double-clicks each file. In a cloud drive such as Google Drive, she opens the drive in her browser, goes to the folder and clicks each file. If the folder is nowhere to be found, she asks Claude:

```
Where exactly did you save my files? Give me the full location.
```